**Four TRES Finance Plugin Skills Compared by Input and Output**

Several skills in the TRES Finance plugin for Claude Code end in something a person reads: a diagram, a report, a workbook or a summary. They differ in what they start from and what they hand back.

| Skill | Starts from | Produces |
|---|---|---|
| `tres-tx-story` | A transaction hash | An animated SVG flow diagram and a plain-language explanation |
| `tres-asset-balance-validation` | Wallet balances in TRES Finance, checked against DeBank | An interactive HTML report and a PDF |
| `tres-export-3rd-party-contacts` | `accountTxsSummary` | A two-tab XLSX workbook |
| `tres-report-analyzer` | An uploaded TRES report export (XLSX) | A summary of anomalies and action items |

The narrowest of the four is `tres-tx-story`, which looks at a single blockchain transaction and draws every asset movement in it before explaining in words what happened.

Balance validation works at the wallet level and covers both token balances and positions in DeFi (decentralized finance) protocols. Its report and PDF use six status badges: match, minor, major, missing, untracked and position.

Two of the skills deal with spreadsheets, in opposite directions. The contacts exporter writes one: it gathers unidentified external addresses, deduplicates them, orders them by activity, and builds an import-ready Contacts tab alongside an Address details tab, ready for labeling and re-import into TRES. The report analyzer reads one: it works out which report it has been given from the sheet structure, then runs targeted checks with `scripts/analyze_report.py`.